After Claude puts a question to you, your answer now comes before anything else it had lined up: the remaining actions in that reply are not run, and Claude makes its decision afresh using what you said. Claude Code 2.1.345 introduced this. In that version, the choice of using the Explore and Plan agents in plan mode also moved to Claude, which proposes plan mode only in cases where the right approach isn't clear.